A moving company's developer has written a small cleanup script that rewrites service addresses, removing final slashes and capital letters, before saving logins for the crew-scheduling agent. For matching credentials in Claude Managed Agents (beta), the script is unnecessary. When a session connects to a Model Context Protocol (MCP) server, the platform looks in the attached vault, a registered collection of credentials, and normalizes both addresses before comparing them: the credential's `mcp_server_url` and the `url` declared on the agent. The scheme and host are lowercased, and default ports and trailing slashes are stripped.

These two values therefore match:

```text
https://Crews.Example.com:443/mcp/
https://crews.example.com/mcp
```

Normalization stops there. A different path, another subdomain or a non-default port still prevents a match. On Amazon Bedrock, AgentCore Gateways replace server URLs.